**Q: I came across something called GetWhys while browsing plugins for Claude. What does it actually do?**

GetWhys is a plugin listed in the Claude marketplace on claude.com. According to its listing, it grounds marketing, sales, and go-to-market work in what real buyers said. The material it draws on is your own GetWhys content, of three kinds: interviews, personas, and messaging frameworks. The listing puts it this way: "Ground marketing, sales, and go-to-market work in what real buyers said, using your GetWhys interviews, personas, and messaging frameworks." The plugin's page has an "Add to Claude" link for adding it.